**Q: Our folder has ERP exports but nothing from the historian. Does Claude for Manufacturing just flag that as missing?**

It does more than flag it. When exports don't exist yet, or any one expected source is absent from the export folder, the `onboarding` skill tells Claude to write an export request specification for that source in the same run, rather than only listing it as a gap. A missing historian or quality export gets a spec just as an empty folder would. The specification covers exact fields with types and units, format, naming, landing path, cadence, window and late-record handling. The details are in the skill's `reference/interview.md`.